Designing an AI agent that talks over email raises several architectural questions. Why should the agent have a dedicated inbox rather than a human's email account? What are the tradeoffs between infrastructure and provider options? How does the one-inbox-per-agent pattern fit in? Within the AgentMail plugin on the Claude marketplace, these subjects are handled by the component named `agent-email-patterns`.